A help-desk bot running on Claude in Microsoft Foundry starts returning errors after a one-line edit. The developer had added `speed: "fast"` to requests aimed at a `claude-opus-5-5` deployment, knowing that Claude Opus 5.5 can generate output more quickly.

The model does support fast mode, the premium-priced option with up to 2.5x higher output tokens per second. The rejection comes from the deployment. On Microsoft Foundry, a deployment returns an error for any `speed` value it does not support, even when the underlying model supports that speed. A `claude-opus-5-5` deployment rejects `"fast"` for this reason.

The fix has two parts. The developer points the bot at a deployment of `claude-opus-5-5-fast`, the fast mode model ID for Claude Opus 5.5, and removes `speed` from the request, because the deployment determines the speed.